**I caused the idle myself. Which one do I trust?**

*Experienced with Claude Managed Agents (beta), but unsure here: my client interrupts the session, it goes idle, and dynamic workflow runs may or may not have ended recently.*

Ask whether any workflow run has ended since the last idle that counted toward deciding the work was done.

If one has, ignore the idle that your own request caused and wait for the next. After an interrupt the condition is tighter: count only an idle that comes after your next `user.message` or `user.define_outcome`.

If no run ended in that period, treat the idle like any other. The usual test then applies, which is `stop_reason` `end_turn` with no run open. A run that your interrupt paused is still open.